"Edit Widget" switches which custom Claude widget a Home Screen spot shows: touch and hold the widget, tap "Edit Widget," and choose another. To resize, touch and hold it and tap a size. Custom widgets are widgets that Claude makes in a chat in Claude for iOS, in beta on the Pro, Max, and Ultra plans. They follow the device's text size: above the default, text grows where it has room, and at accessibility text sizes a large widget shows less content in larger text.